The transition style picker in the QuickDesign skill (anthropics/claude-plugins-community) appears when the user has not named a style. It asks "How should the segments cut together?" and lists three options. Single reference is recommended: the same source image for every segment, cheapest, and the default for plain UGC (user-generated-content style) video. Angle-cut uses a banana edit, a Nano Banana image edit, per segment for new angles, at +12-48 credits per edit. Framing progression goes wide → medium → close, editing only the macro middle segment, and suits product reveals.